# Decision guide: which Vuetify MCP tool fits the job

Vuetify MCP is a hosted Model Context Protocol (MCP) server that exposes Vuetify material as named tools. The questions below lead from a task to the tool names for upgrades, Vuetify0 and shared items.

**Is the project moving to a newer Vuetify version?**
Vuetify MCP provides a pair of upgrade tools, `get_upgrade_guide` and `get_v4_breaking_changes`. They correspond to the v3→v4 upgrade guidance that the server offers.

**Is the work on Vuetify0, the headless composable and component surface?**
Five tools carry the `get_vuetify0_` prefix.
- For components, the choices are `get_vuetify0_component_list` and `get_vuetify0_component_guide`.
- For composables, they are `get_vuetify0_composable_list` and `get_vuetify0_composable_guide`.
- For exports, the tool is `get_vuetify0_exports_list`.

**Does the task concern a Vuetify Bin?**
A new one is made with `create_vuetify_bin`, while `get_all_bins` and `get_bin` retrieve bins.

**Does it concern a Playground demo?**
The matching tools are `create_vuetify_playground`, `get_all_playgrounds` and `get_playground`.

**Is a vtfy.link short URL wanted?**
Links are handled by `create_vuetify_link` and `get_all_links`.

**Has a bug turned up?**
The server includes `create_bug_report`.

One condition applies to bins, playgrounds and links. Creating or updating them uses Vuetify One OAuth, not a pasted API key, whereas the public documentation tools work without any account.